**Q: What should I grep our config URLs for so that self-hosted Claude Managed Agents 0.20.0 boots? We're on 0.16.0.**

Search for two patterns, because each one prevents startup.

**`http://`** (applies from 0.17.0 or earlier): An `issuer_url` must be moved to HTTPS. A secret manager address must use `https://`, and that includes variables such as `AWS_ENDPOINT_URL`.

**An `@` after the host** (applies from 0.16.0 or earlier): The fix depends on where it appears. In the server's `ANTHROPIC_BASE_URL`, an AWS endpoint, or a credential profile's `base_url`, write it as `%40`. An `issuer_url` is the exception: ask your identity provider for an address that has no `@` after the host.

Starting from 0.16.0, you need both checks.